Renamed repositories are a hazard for any saved copy of a Claude Tag Bundle's GitHub repository list. The former name of a renamed repository can grant access to a different repository that has taken that name. To avoid this, update the names in your stored list from a new read of the Bundle, and only then send an update. The advice applies to the Claude Tag API, which is in beta and available only to Claude Enterprise organizations.